**Q: In the Zoom plugin's REST and webhooks chaining guide, the OAuth skill only gets pulled in for REST calls, correct?**

No. `chooseRestWebhookChain(query)`, the TypeScript function in the guide from the partner-built Zoom plugin in Anthropic's knowledge-work-plugins repository, adds `zoom-oauth` when either REST or webhooks are needed:

```ts
const selectedSkills = ['zoom-general'];
if (needsRest || needsWebhook) selectedSkills.push('zoom-oauth');
if (needsRest) selectedSkills.push('zoom-rest-api');
if (needsWebhook) selectedSkills.push('zoom-webhooks');

return {
  selectedSkills,
  executionOrder: selectedSkills,
};
```

A webhook-only query therefore yields `zoom-general`, `zoom-oauth` and `zoom-webhooks`. Every chain begins with `zoom-general`, and when both needs are present `zoom-rest-api` comes before `zoom-webhooks`. The function returns a `SkillChain` with two fields, `selectedSkills` and `executionOrder`, and both hold the same list.